`setup.enabled` decides where the proxy in Anthropic's MCP tunnel Helm chart (Claude Platform, research preview) gets its tunnel domain. When the value is true, the chart takes the domain from the Secret and injects it as a `-tunnel-domain` flag. When the value is false, the domain is a required setting that the operator copies from the tunnel's detail page in the Claude Console:

```yaml
setup:
  enabled: false

gateway:
  config:
    tunnel_domain: YOUR_TUNNEL_DOMAIN_HERE
```